**Two Ways to Capture a Task in `build-agent`: A Comparison**

Anthropic's Small Business plugin includes a skill called `build-agent`, which converts a hand-done routine into a reusable skill. It is meant to trigger on remarks such as "automate this for me," "build me an agent" or "I do this every week," and also when an owner describes a routine without requesting automation at all. Once it is triggered, its first step has two possible starting points, and the skill rates the first as much better.

| | The owner just did the task in the conversation | The owner has not done it in the conversation |
|---|---|---|
| Ranking | Best | The alternative |
| Raw material | The transcript, which serves as the specification | The owner's account of the last time they did the task |
| Instruction to Claude | Extract the specification; do not re-interview | Ask for a concrete walk-through |
| What carries the most value | The owner's corrections | Real specifics over abstract description |

In the first case, the skill prizes corrections because they encode judgment the owner would never have thought to state. They also usually mark the judgment points in the task. A firm correction like "no, not that one — we skip anything under USD 50" is a rule. A wavering "hmm, depends" indicates an approval gate, a step where the finished skill pauses for the owner to decide.

In the second case, the skill contrasts two answers. "I reconcile commissions" says little, while "last Tuesday I pulled the carrier file, matched it against what we'd booked, and chased six discrepancies" says more. For guidance on getting a complete picture without an interrogation, the skill directs Claude to `reference/capture.md`.